Mei teaches an evening programming class and is preparing a demo that prints Claude's streamed output piece by piece. Her students know plain loops but have barely met blocks, so she wants the simplest syntax. A second exercise walks through paged list results with an enumerator.

The Anthropic Ruby SDK (anthropic-sdk-ruby) addressed both in version 0.1.0-alpha.1, released on 2025-04-08. It added `for item in stream` style iteration on `Stream` objects. With a `Stream` in the variable `stream`, the loop is:

```ruby
for item in stream
  p item
end
```

This addition was listed as a breaking change, so Mei should recheck streaming examples written before that alpha release. For the second exercise, the same version fixed Ruby's `to_enum` and `enum_for` built-ins, which return enumerators, for the SDK's pagination classes.